**PII and the memory tool**

Personally identifiable information (PII) needs caution when used with the Claude API memory tool, the client-side tool whose files persist between sessions in a `/memories` directory. Before user data is persisted in memory files, the developer should check data privacy regulations such as GDPR and CCPA. The rule for secrets is stricter than the one for PII: API keys, passwords and tokens are never to be stored in memory files at all.